# Troubleshooting: `await using` causes problems in a V2 session project

**Applies to:** TypeScript Agent SDK 0.2.x and its V2 session API. V2 is no longer supported and was removed in version 0.3.142.

**Symptom.** A project opens a multi-turn conversation with `unstable_v2_createSession()`, which accepts an options object containing a `model` string (plus additional supported options) and returns an `SDKSession`. The toolchain has trouble with this declaration:

```typescript
import { unstable_v2_createSession } from "@anthropic-ai/claude-agent-sdk";

await using session = unstable_v2_createSession({
  model: "claude-opus-4-7"
});
// Session closes automatically when the block exits
```

**Cause.** `await using` is a language feature for automatic resource cleanup that needs TypeScript 5.2 or later. Where it works, the session is closed for you once execution leaves the enclosing block. An older TypeScript version doesn't have it, and other compatibility issues can also get in the way.

**Fix.** Switch to manual cleanup. Declare the session with `const` and call `close()` when the work is done:

```typescript
import { unstable_v2_createSession } from "@anthropic-ai/claude-agent-sdk";

const session = unstable_v2_createSession({
  model: "claude-opus-4-7"
});
// ... use the session ...
session.close();
```

**If nothing prints.** Neither snippet sends a message, so running them as written produces no output. A conversation needs `session.send()` followed by a loop over `session.stream()`.

**If the function itself is missing.** Check the installed SDK version. The package went from 0.2.x straight to 0.3.142, and that release dropped `unstable_v2_createSession` along with the `SDKSession` type. Either pin the last compatible line with `npm install @anthropic-ai/claude-agent-sdk@0.2`, or migrate to `query()` and pass it an `AsyncIterable<SDKUserMessage>` for multi-turn conversations.